# Case study: three files in a newsroom assistant

A publisher built an editing assistant on the Claude API, using a model with preserved thinking that also accepts system messages. Three files fed the assistant, and each reached Claude by a different route.

**The operator's rules.** Only the team running the product could edit this instruction file. It was loaded once into a system message, and every revision was appended as a further one.

**The reporter's brief.** The user wrote it and expected Claude to follow it, so it went in a user message.

**The shared `CLAUDE.md`.** Dozens of contributors could change it. The team asked the deciding question for files and stored memory: would the user expect Claude to trust this? The answer was no. Because of indirect prompt injection, its text traveled only inside a `tool_result` block, beginning with the very first version. It never appeared in a system message or in the text of a user message, and new conversations kept it out of `system`.

Two delivery methods exist when such a file loads or changes:

1. Tell Claude to read the file with a tool, without including the file's text.
2. Wait for the next user message, then append the call yourself: an `assistant` message with a `tool_use` block, followed by a `user` message whose `tool_result` block holds the text.

The team picked the second.

One line in the operator's rules said that published articles were read-only. A system message does not guarantee that Claude obeys an instruction, so the engineers also made the code that ran the tools reject writes to published articles.